Stale code samples plague a developer-documentation site, so its maintainer is building an assistant that compares pages against the repositories. The agent in charge should plan and rewrite pages, with all GitHub lookups left to a single helper.

Claude Managed Agents (beta) makes MCP servers agent-scoped, which gives exactly this split. Declare the GitHub server only on the subagent that needs it, as in this Python call:

```python
research_agent = client.beta.agents.create(
    name="researcher",
    model="claude-haiku-5-5",
    mcp_servers=[
        {"type": "url", "name": "github", "url": "https://api.githubcopilot.com/mcp/"},
    ],
    tools=[{"type": "mcp_toolset", "mcp_server_name": "github"}],
)
```

The lead agent lists the researcher in `subagents.predefined_agents` and leaves the server out of its own definition, so it has no access to GitHub. Authentication comes from the session: pass the vault that holds the GitHub credential in `vault_ids` at session creation, and it supplies that credential to the researcher's thread.